**Snippet wanted: allow/deny for a paused tool call, Go, Claude Managed Agents.**

Initialize the result to deny, upgrade it to allow only if your check passes, and send it with the paused event's ID:

```go
result := anthropic.BetaManagedAgentsUserToolConfirmationEventParamsResultDeny
if approve(current) {
    result = anthropic.BetaManagedAgentsUserToolConfirmationEventParamsResultAllow
}
confirmation := &anthropic.BetaManagedAgentsUserToolConfirmationEventParams{
    ToolUseID: current.ID,
    Result:    result,
}
```

In this code `current` is the event from `stream.Current()` whose `EvaluatedPermission` is `anthropic.BetaManagedAgentsAgentEvaluatedPermissionAsk`, meaning the call is waiting for your decision. Put `confirmation` in the `OfUserToolConfirmation` field of an `anthropic.BetaManagedAgentsEventParamsUnion` and send it with the beta method `client.Beta.Sessions.Events.Send`. The `approve` function is yours to write, and it returns a `bool`. For runs that no one is attending, make it return false so the call is denied.